A skeptical senior developer has tried chat windows inside coding tools and found that they know nothing about his project. He asks what would be different about the assistant in Postman. Anthropic's case study answers that Postman's Agent Mode, powered by Claude models by default, is set apart from a generic chatbot by operating with full context of the developer's workspace. That context covers collections, environments, tests, API history, and underlying code in native Git and filesystem workflows.

It also acts on that workspace. Postman CEO Abhinav Asthana explained, "It connects model reasoning to real Postman operations like creating collections, updating tests, modifying specs, and working with Git and the filesystem." He added that using context from existing collections lets developers reduce manual work while maintaining organizational standards and quality.